**Review meeting minutes: one refusal cost module for all our Claude deployments**

*Item 1: Do we need a module per cloud?* No. Billing for refusals (a Claude model declining a request) and fallback (retrying on another model) follows the same rules on every platform. Microsoft Foundry, Claude Platform on AWS, the Claude API, Amazon Bedrock, Amazon Bedrock (bedrock-runtime) and both the Anthropic managed and Google managed forms of Claude Models on Google Cloud are all listed as stable. Decision: build one shared module.

*Item 2: Which models does it cover?* Twelve are listed as supported: `claude-fable-5-2`, `claude-mythos-5-2`, `claude-fable-5-1`, `claude-mythos-5-1`, `claude-fable-5`, `claude-mythos-5`, `claude-opus-5-6`, `claude-opus-5-5`, `claude-opus-5`, `claude-sonnet-5-6`, `claude-sonnet-5-5` and `claude-haiku-5-5`. Decision: seed the module with these IDs.

*Item 3: Can the module read a billed flag?* It cannot, because a refusal response includes no such field. The module must combine `stop_details.category` with whether the model produced output. One attendee suggested relying on `usage`, which was ruled out because unbilled refusals report tokens there as well.

*Item 4: How are services on server-side fallback handled?* With server-side fallback, each attempt is reported in the one response. Decision: the module prices attempts individually, using the rates of the model behind each. Neither a refusal nor a fallback carries an extra fee.

*Item 5: Routing after a fallback.* The group agreed to keep a conversation's later turns on the model that answered, which spares an attempt likely to be refused again. It accepted losing the original model for those turns.